**`get_quote`: description and parameters**

`get_quote` is the only tool defined in Anthropic's customer support agent guide, a Python chatbot for car insurance built on the Claude API. It is a client-side tool, so the application performs the calculation. Its description reads "Calculate the insurance quote based on user input. Returned value is per month premium." Two parameters, `make` and `model`, are strings. The other three, `year`, `mileage` and `driver_age`, are integers. None is optional, as its `input_schema` shows:

```python
"required": ["make", "model", "year", "mileage", "driver_age"],
```